**My request adding a user to a Claude Enterprise group timed out, and the retry came back 400. Did something break?**

Possibly nothing did. The Admin API rejects a duplicate: posting a `user_id` that is already in the group to `/v1/organizations/rbac_groups/{rbac_group_id}/members` returns 400 instead of succeeding a second time. A first attempt that went through would therefore make the retry fail. A 400 also comes back for `scim` groups, whose membership your identity provider manages, so list the group's members to confirm rather than assuming. When an add succeeds, the response looks like this:

```json
{
  "type": "rbac_group_member",
  "rbac_group_id": "rbac_group_01UvWxYzAbCdEfGhIjKlMn",
  "user_id": "user_01AbCdEfGhIjKlMnOpQrSt",
  "email": "jane@example.com",
  "created_at": "2026-07-09T18:00:00Z"
}
```

The add call requires the `write:rbac_groups` scope.